hubspot-crm-api-readiness is a planning skill in HubSpot Skills - Automations.app, a plugin listed in the Claude marketplace. Its listing says that it plans read-only data pulls from the HubSpot CRM API, that is, retrievals that do not change CRM records. The planning covers object associations, property selection, pagination, and limits. Where several other skills in the plugin audit or analyze HubSpot data, this one is described with the verb "plan".